**Every computer in our OpenTelemetry collector reports our Claude Code hook, so I've told my manager we're at full coverage. Safe to say?**

Not yet. The collector only knows about sessions that send telemetry, and a session that sends nothing doesn't appear at all. A developer who is signed out is one such case. That developer's sessions run without the hooks from your Enterprise Admin Console, even on a computer that shows up in your results. Compare the computers in the collector with your organization's own list of computers to find the ones that never report. To keep developers from skipping your hooks in the terminal by signing out, require the sign-in with managed settings.